An error made while planning or analyzing carries into every later deliverable. Charlie Flanagan, Chief AI Officer of Balyasny Asset Management, said in September 2026 that this is why the firm wants its strongest available model at those stages of BAMAgent, its internal platform for deploying agents, where problems are broken down, relevant evidence is selected and conflicting signals are reconciled. The model it prefers for that role is Claude Fable 5.